**Can I just have the AI produce the whole thing and then check it at the end, the way I'd read a finished draft?**

Yes, and Claude Academy's AI Fluency for Scientists (beta) calls this role "You at the back." The AI handles the whole research workflow and drafts the work from start to finish, and your part is to review it. The condition attached to the role is that nothing goes out until it meets the standard you set, so you need a standard to review against. The course lists this as one of five possible roles and treats none as best. You are still accountable for the work, even though the AI drafted all of it.